Running a Managed Agents deployment from Rust gives back a run object and not the deployment: the type is `BetaManagedAgentsDeploymentRun`, so code that expects a `BetaManagedAgentsDeployment` from this call has the wrong type. The underlying request is a POST to `/v1/deployments/{deployment_id}/run`. In the Anthropic Rust SDK, the beta method that makes it is `run` on `client.beta().deployments()`, and its argument is a `DeploymentRunParams`.

```rust
// run_params is a DeploymentRunParams
client.beta().deployments().run(run_params).await // BetaManagedAgentsDeploymentRun
```